**A 403 from Agent Platform: permission denied, not expiry**

When the identity behind a Claude Code request is missing an IAM permission, or the Google Cloud project doesn't have the chosen model enabled, Google Cloud's Agent Platform typically refuses the call with a 403. That status means authorization was denied. Agent Platform reports expired credentials with a 401, which Claude Code labels `Google Cloud credentials expired or invalid`. From v2.1.273 on, Claude Code reports the 403 with a message that begins `Google Cloud authentication failed`, so that phrase points first toward permissions and model access.